**Q: I work in utilization review at a health insurer and someone mentioned a prior auth skill from Anthropic. What does it actually do?**

The Prior Authorization Review Skill (`skills/prior-auth`) is a Claude Code skill in Anthropic's Claude for Healthcare plugin, published in the GitHub repository anthropics/healthcare. It helps automate the prior authorization (PA) review that a health insurance payer professional performs. The skill processes PA requests arriving from healthcare providers, checks medical necessity against coverage policies, and produces a proposed authorization decision with complete documentation. That proposal goes to the professional for review and sign-off. Its recommendations are drafts, and the plugin containing it is experimental and should not drive coverage decisions without qualified human review.